**When a failed request gets saved as "no cost code"**

An architecture studio allocates Claude Enterprise usage to building jobs by the cost code that staff set on each project. Its script catches every error and writes "uncoded", and it also has a branch for `null` that never runs.

The codes are tags. In the Compliance API, Get project details returns them in a `tags` object, and List projects doesn't return them. As with a chat's `tags`, the object maps each key to its current value, such as `{"cost_code": "CC-4410"}`.

The object is never `null`. It is `{}` in cases such as a deleted project or an organization that isn't eligible for tags. If the API can't read the tags, the request returns a 503 error. The script should retry that request with backoff, because a 503 doesn't show that the project is untagged.